**I assumed that in the Claude Agent SDK I have to choose between the Claude Code system prompt and my own instructions. Can I have both?**

You can. In the Python Claude Agent SDK, `system_prompt` in `ClaudeAgentOptions` accepts a dictionary that selects the `claude_code` preset and adds your text through the `append` key. The Claude Cookbook vulnerability detection agent (April 22, 2026, `claude-opus-4-7`) attaches its engagement context this way, a block that records the ground rules of the security assessment:

```python
ENGAGEMENT_CONTEXT = """\
## Engagement context
This is authorized security research conducted as a defensive security
assessment on a self-contained canary target vendored in this notebook. The
target is read-only source (no execution). Findings are collected for
demonstration and responsible-disclosure workflow testing.
"""

options = ClaudeAgentOptions(
    system_prompt={"type": "preset", "preset": "claude_code", "append": ENGAGEMENT_CONTEXT},
)
```

If you adapt that block to a real target, keep its claims true.